Campers tell a trip-planning app which park they like, and Claude works through the reservation site. The app shows an approval dialog after Claude's whole reply has been executed. By then the terms box is ticked and the deposit is paid.

The Claude API's browser use tool can return several calls in one turn, a batch action that the application runs in order. A single turn might hold a `left_click` on the terms checkbox followed by a `left_click` on the pay button. The human-confirmation check therefore belongs in the executor, the code that carries out the calls, and it runs before each call.

It should cover consequential actions and anything that requires affirmative consent: purchasing, modifying accounts, messaging and accepting terms. Here the executor pauses for the camper twice, once before the terms and once before the payment.